**`convert_tools` in the Rust MCP client**

`convert_tools` is a free function in the Rust version of the Model Context Protocol (MCP) "Build an MCP client" tutorial. It takes the tools that an MCP server lists and copies each one's name, description and input schema into a `ToolDefinition`. That type serializes to the shape that the `tools` parameter of Anthropic's Messages API expects. A tool without a description produces a definition with the description omitted.

```rust
fn convert_tools(tools: &[McpTool]) -> Vec<ToolDefinition> {
    tools
        .iter()
        .map(|tool| ToolDefinition {
            name: tool.name.to_string(),
            description: tool.description.as_deref().map(str::to_string),
            input_schema: Value::Object(tool.input_schema.as_ref().clone()),
        })
        .collect()
}
```